**Worked example: checking and disclosing a briefing drafted with Claude**

Priya has used Claude to help draft a briefing on a subject that she knows only a little about. Two jobs remain: checking the draft and telling her readers that AI was involved. She turns to Claude Academy's "Collaborating with AI" collection, which teaches the AI Fluency framework for working with AI safely and effectively.

**Step 1: Learn what checking normally means.** Priya reads "Anthropic Education Report: How people check Claude's work". It reports that checking is usually a matter of verifying Claude's work against something external. She compares each figure in the draft with the published material that it came from.

**Step 2: Recognize the main obstacle.** The same report names lack of domain expertise as the biggest barrier to checking Claude's work. That matches Priya's position, since two paragraphs make claims that she cannot judge on her own. She asks a colleague who knows the field to review them.

**Step 3: Write the disclosure.** For the second job, Priya opens "Writing an AI diligence statement", the Claude Academy resource that helps people create transparent, specific disclosures of AI use in their work. Her first attempt reads, "AI was used." She wants something more specific, so she rewrites it to say that Claude helped produce the first draft, that she compared the figures with their published origins, and that a colleague reviewed two paragraphs.